**I administer Claude Code for our company. If I push server-managed settings that need security approval, will people be prompted in the middle of an install or update?**

Normally not, on Claude Code v2.1.246 and later. `claude install` and `claude update` don't display the security approval dialog. They run with the settings the user last approved, and the dialog shows up in that user's next interactive session.

One exception applies. If your organization's startup configuration waits for the settings fetch, for example because it sets `forceRemoteSettingsRefresh`, the dialog still appears during those commands. Since the dialog needs a terminal on stdin, an install run from a pipe, such as `curl -fsSL https://claude.ai/install.sh | bash`, still fails with `Raw mode is not supported`.